# Questions developers ask about failed tool calls in the Claude API

These answers apply to a hand-written agentic loop: your code calls the API, runs each tool that Claude requests in a `tool_use` block, and returns the outcome in a `tool_result` block.

**My tool threw an exception. Should the program stop?**
No. Failure is normal for tools. A calendar API may refuse an event because the guest list is too long, or a date may be malformed. Catch the error and return its message to Claude in a `tool_result` block that carries `is_error: true`.

**Is there a special block type for failures?**
There is none. A failed result keeps `"type": "tool_result"`, keeps the `tool_use_id` that matches the `id` of the call, and puts the error text in `content`. The added flag is the single difference. In Python, with `block` as the `tool_use` block and `exc` as the caught exception:

```python
{
    "type": "tool_result",
    "tool_use_id": block.id,
    "content": str(exc),
    "is_error": True,
}
```

**What can the model do with the error?**
A model such as `claude-opus-5-6` receives both the flag and the text. It can call the tool again with corrected input, ask the user to clarify, or explain the limitation.

**Claude asked for two tools in one response and only one failed. Do I send the failure separately?**
Send them together. While `response.stop_reason == "tool_use"`, gather a result for every `tool_use` block, successful or failed, in one `tool_results` list. Append `response.content` to the history as the assistant message, append the whole list as one user message, and call `client.messages.create` again.